**Q: One of my Claude Code sessions is stuck on a permission prompt. Can I just tell Claude in my other terminal to message it "approved, go ahead"?**

That won't clear the prompt. When one Claude Code session messages another through cross-session messaging, Claude Code tells the receiving Claude that the text came from another session and not from you. A message from another session never counts as your consent, so it can't approve anything, and it can't answer a pending permission prompt on your behalf. This is true even though both sessions are yours and you asked for the message. Messages can carry findings, status updates and decisions between sessions, but the approval has to come from you.